**Q: What audiences can a chat message target in the Zoom Meeting SDK for Windows? I need the exact enum names.**

The enum is `SDKChatMessageType`, and the Windows chat example in the partner-built Zoom plugin, in Anthropic's knowledge-work-plugins repository, lists five values:

```cpp
enum SDKChatMessageType {
    SDKChatMessageType_To_None,              // Invalid
    SDKChatMessageType_To_All,               // To everyone
    SDKChatMessageType_To_Individual,        // Private message
    SDKChatMessageType_To_Individual_Panelist,  // Webinar panelist
    SDKChatMessageType_To_WaitingRoomUsers   // To waiting room
};
```

`SDKChatMessageType_To_None` marks an invalid type. The remaining four address everyone, one person privately, a webinar panelist, or the waiting room. You pass the chosen value to `SetMessageType` on `IChatMsgInfoBuilder`, the message builder. The example pairs `SDKChatMessageType_To_All` with receiver 0 and `SDKChatMessageType_To_Individual` with a specific user ID.